**A mixed Helm and Docker Compose tunnel audit**

Picture a Claude Enterprise MCP tunnel with one Helm install, one Docker Compose install, a host added to the latter, and a forward proxy on the network. The added host shares its first host's certificate authority (CA), and the forward proxy's CA isn't expected in the match against the tunnel page's **Certificates** list. The Helm install is identified by its own name and cluster context, the Docker Compose install by its own deployment directory. Each of those yields a CA fingerprint for the Owner to compare.